A newsroom editor finds the team's Slack assistant too wordy and asks the staff developer to change it. The developer needs to know which file to open and how the change goes live.

The Slack × Claude Managed Agents quickstart in anthropics/claude-quickstarts splits changes in two. Agent-side changes are made in `agents/slack-assistant.md`, the file that the agent is created from. After editing it, the developer runs a bare `ant apply` with `--yes`, using the `ant` CLI:

```bash
ant apply --yes
```

This publishes the edit as a new agent version.

Session-side changes are made in `src/agent.ts` instead. Some extensions touch both places: MCP tools, for example, need entries in `agents/slack-assistant.md` and also `vault_ids` on the session. A given change may therefore call for one edit or for both.